A freelancer is handing over an aquarium's feeding-schedule assistant, in which Claude calls tools on servers inside the building's network. His handover template has a row for each dependency's published eligibility labels, and the HIPAA cell is still blank.

The dependency is MCP tunnels on Claude Platform, the feature that connects a workspace to private Model Context Protocol (MCP) servers for the Messages API and Claude Managed Agents. The correct entry for HIPAA is "Not eligible". The neighboring cell gets the same words, because MCP tunnels are also not eligible for zero data retention (ZDR). The endpoint that both statuses apply to is `/v1/tunnels`. The row should also record that MCP tunnels are in research preview on every model, provided as-is without any uptime, support or continuity commitment, and that Anthropic may modify or discontinue them at any time.